**When an MCP client omits the `scope` parameter**

Sending no `scope` at all is the last resort, used only when two earlier places give no answer. First in line are the scopes that the server's 401 `WWW-Authenticate` header names, such as `scope="mcp:tools"`. Second is the full `scopes_supported` list in the Protected Resource Metadata document, the JSON file describing the protected server. This order is the scope selection strategy that clients should follow in the OAuth flow of the Model Context Protocol (MCP, version 2026-07-28, HTTP transports).